`belongs to a different repository` and `is a leftover worktree` are two Claude Code worktree errors with the same meaning. A worktree is a separate working directory with its own branch, and Claude Code picks its directory from the name you pass, by default `.claude/worktrees/<name>/` at the repository root. Either error tells you that git ties the directory for that name to another location. Copying or moving a project is one way to end up in this state.